Where do the request types come from when Rust code asks the Claude API for schema-shaped JSON through structured outputs? The program below shows the skeleton: an async entry point marked `#[tokio::main]` and returning `anthropic::Result<()>`, a client from `Client::from_env()?`, and a user turn from `MessageParam::user(prompt)`.

```rust
use anthropic::{
    Client,
    types::messages::{MessageCreateParams, MessageParam, Model},
};
use schemars::JsonSchema;
use serde::Deserialize;

#[derive(Debug, Deserialize, JsonSchema)]
struct Lead {
    email: String,
}

#[tokio::main]
async fn main() -> anthropic::Result<()> {
    let client = Client::from_env()?;
    let prompt = "Extract the address: write to ana@example.com.";
    let question = MessageParam::user(prompt);
    let params = MessageCreateParams::builder()
        .model(Model::ClaudeOpus5_6)
        .max_tokens(1024)
        .messages([question])
        .build();
    let response = client.messages().parse::<Lead>(params).await?;
    println!("{:?}", response.parsed_output?);
    Ok(())
}
```

In the Claude Rust SDK, `Client` sits at the `anthropic` crate root, and `MessageCreateParams`, `MessageParam`, and `Model` come from `anthropic::types::messages`.